To log which model declined a turn and which one picked it up, a Claude API application using server-side refusal fallback (the beta `fallbacks` parameter) inspects the response content. Each model that ran and declined during the turn leaves one marker there. The declining model appears in `block.from.model` and its successor in `block.to.model`. These markers are the blocks with `type: "fallback"`, found in the TypeScript SDK loop below.

```typescript
for (const block of response.content) {
  if (block.type !== "fallback") continue;
  console.log("Declined:", block.from.model);
  console.log("Continued:", block.to.model);
}
```